Elena built a latency report from her gateway's record of tool timings, and two results look wrong. Many turns seem to have used no tools, and the timings never equal the pause between requests.

Both come from how Claude Code fills `x-claude-code-prev-tool-durations`, the gateway hint header (v2.1.273 or later) that lists tool run times, for example `Bash=742;Read=9`. Compaction calls, side requests, and the first request of a new prompt never carry it. A missing header shouldn't be read as a turn that ran no tools.

The sums differ for two reasons. Each time excludes permission prompts and hooks, and parallel tool calls each report their own time. The entries therefore don't add up to the gap between requests. Elena marks absent headers as unknown and reports each tool's time separately rather than as a total.